Moving a Claude Opus 4.5 call from the Claude API to Amazon Bedrock changes the model string. On the Claude API the model is `claude-opus-4-5-20251101`, while Bedrock identifies it in its own style, with a prefix and a suffix around that name: `global.anthropic.claude-opus-4-5-20251101-v1:0`. Requests for this deprecated model go through Bedrock's InvokeModel API or Converse API, and both belong to the `bedrock-runtime` endpoint.